**Worked example: a small business subscribes to Claude Max**

Marta runs a design studio and is buying an individual Claude Max subscription for her work. She has a VAT (value-added tax) ID and wants it on the account. Claude's Pro, Max, and Ultra signups may offer a place for a Tax or VAT ID, depending on where the subscriber is located, so she watches for it as she goes.

She types in her address. Because it is eligible for tax purposes, an optional Tax or VAT ID field appears. She enters the studio's ID, and since it is typed correctly, she is able to carry on with the signup.

Her payment card is in her own name, but she wants invoices to show the studio. In Settings > Billing, while updating the payment method, she checks "Use a different name on invoices" and writes the studio's name in the "Bill to" field so that it is reflected on her invoice.

Some months later the studio's VAT ID needs changing. Marta logs in to Claude, clicks her initials in the lower left corner, and selects "Settings". She goes to Settings > Billing, presses "Update" next to her payment method, replaces the ID in the payment update form, and saves. The new ID applies to future billing cycles, while her completed invoices remain unchanged.